**`stop_reason: "tool_use"` at the end of a tool search response**

`stop_reason: "tool_use"` closes a Claude API response in which Claude has called a tool that it discovered. With the tool search tool on Claude 4.5 and later models, that one response can already include text blocks, the search call and the search results, followed by the call itself:

```json
{
  "type": "tool_use",
  "id": "toolu_01XYZ789",
  "name": "get_weather",
  "input": { "location": "San Francisco", "unit": "fahrenheit" }
}
```

The developer executes `get_weather` and answers with a `tool_result`, the same as in standard tool use.